**`input_tokens`, `output_tokens`, `cache_read_tokens` and `cache_creation_tokens` in Cowork monitoring**

These four attributes appear on `api_request`, the OpenTelemetry event that Cowork logs for each API request to Claude. `input_tokens` holds the number of input tokens and `output_tokens` the number of output tokens. `cache_read_tokens` counts tokens read from cache, while `cache_creation_tokens` counts tokens used for cache creation. Cowork's OpenTelemetry monitoring is offered on Team and Enterprise plans, with Claude desktop app version 1.1.4173 or later required for sessions that run on a user's computer.